**Declaring that an MCP server offers argument suggestions**

Any Model Context Protocol (MCP) server that offers autocompletion suggestions for prompt arguments or resource template arguments has to say so in its capabilities. The declaration is mandatory: the 2026-07-28 MCP specification states it as a MUST. The server satisfies the rule with an entry whose value is an empty object, written as `{"capabilities": {"completions": {}}}`. That entry is the `completions` capability.